A request to Anthropic's Admin API can complete without any error and still lack a field that the calling code depends on, such as `roles` on an RBAC group or `workspace_id` on an API key. The fix is to read the replacement field, which is `role_ids` and `scope` in those two cases. This silent removal affects several Admin API and Claude Enterprise responses on API version `2026-10-21`, the default for newer SDK and `ant` CLI releases.